**Decision guide: storyboard, link review or experiment?**

Social Posts Skills - Automations.app is a Claude marketplace plugin for organic (non-advertising) social posts. This guide matches three situations to three of its skills, following the descriptions in the plugin's listing.

**You have an idea that needs several cards.** Choose `social-carousel-storyboard`. The starting point it expects is a coherent concept, so settle the idea first. From it, the skill produces a multi-card carousel that is accessible and that comes with a narrative, copy for the slides, notes on layout and a handoff.

**You have a post with a link and doubt what it asks readers to do.** Choose `social-link-cta-review`, where CTA stands for call to action. Four things fall under its assessment: the post copy, the intent of the link, the destination and the tracking plan. The question it answers is whether they support a next action that is clear and honest.

**You want to test an editorial choice.** Choose `social-editorial-experiment`. It designs a practical content experiment with three stated components:

1. one controllable editorial variable
2. an outcome contract
3. honest interpretation limits

Because the design has a single variable, a team with several changes in mind should pick one of them for the experiment.

**A short test.** The verb in each description separates the three. The storyboard skill turns a concept into a carousel, the link skill assesses a post's path to action, and the experiment skill designs a test.